A laundromat chain's monitoring service is written in async Python. Its maintainer wants Claude to check a parts vendor's website and operate a desktop machine-control panel, and she is about to wrap everything in threads because she assumes only synchronous classes exist.

Anthropic's Python SDK has async classes for both toolsets:

- `BetaAsyncAbstractBrowserToolset20260801` for the browser toolset, through which Claude navigates, reads and interacts with webpages.
- `BetaAsyncAbstractComputerToolset20260801` for the computer toolset, through which Claude receives screenshots and uses the mouse and keyboard.

The Python SDK's browser toolset guide and computer toolset guide cover them, along with each constructor option. Both toolsets are in beta on select models, including `claude-opus-5-6` on the Claude API, and aren't available in Managed Agents. She still supplies the browser, the desktop and the drivers that operate them.